**Lowercase in Python, capitalized in Go: same field?**

*We're porting session-creation code for Claude Managed Agents from Python to Go, with a C# service to follow. Python uses `metadata` for our S3 paths. Is `Metadata` a different thing?*

It's the same session field. The name is `metadata`, and the C# and Go SDKs spell it `Metadata`. For a self-hosted sandbox it is where file references go, for example an S3 path or a commit SHA, so your ported code should write the same values there. The spelling also applies on the reading side: launch code that retrieves the session through the C# or Go SDK reads `Metadata`. In every language the field holds only a pointer, since Anthropic doesn't mount files into self-hosted sandboxes. Managed Agents is currently in beta.